**What's the right way to cancel background workflow runs in Claude Managed Agents, and how can I tell it worked?**

Ask the agent. In Claude Managed Agents (beta), you stop workflow runs, the background executions of programs that the agent writes to run many agents, by sending a `user.message` telling the agent to stop them. A `user.interrupt` doesn't end them. Each stopped run ends with `result` equal to `{"type": "stopped"}`, which you read on its `workflow_run.status_ended` event.

```python
# Python SDK
client.beta.sessions.events.send(
    session_id,
    events=[{"type": "user.message",
             "content": [{"type": "text", "text": "Stop all of your workflow runs."}]}],
)
```

Watch the budget state. While the session is `idle` with `budget_reached`, this message returns 400 until you raise or remove the budget. That change also resumes the runs the budget paused, unless an interrupt also paused them.